**Sorting a competitor's advertising claim**

Whether a rival's comparative ad is worth pursuing depends partly on what kind of statement it makes, because puffery cannot support a claim. A statement may also be literally false or implicitly false. The governing provision, 15 U.S.C. § 1125(a) (Lanham Act § 43(a)), looks at whether the statement is false or misleading, material, deceptive, commercial speech and injurious. In anthropics/claude-for-legal, this sorting belongs to the trademark mode of the ip-legal plugin's infringement-triage skill, which also has Claude record the substantiation evidence that the claimant holds or still needs. The result is a set of flags for an attorney and not a finding.